Several teams at an accounting software firm share one self-hosted Claude Managed Agents server. The invoicing team gave its agent a read-only scope on the ledger MCP server and assumed that this setting kept everyone else out. A reviewer asked what stops another team from creating an agent that requests more.

With workload authorization grants (beta), where the server trades a signed token for an agent's OAuth access token, the authorization server sets the limits. The scope in a vault credential doesn't settle the matter: by default, any caller with a role on the self-hosted server can create agents and vaults, and so choose the scope. An authorization server rule that's wider than one agent admits other agents.

The invoicing team should therefore have the authorization server allow the ID of its agent, plus each subagent that calls the ledger, for that MCP server and scope.